**The `agent` field in a Bedrock List Sessions response**

`agent` is a field on each session returned by the beta List Sessions endpoint for Managed Agents on Amazon Bedrock (`GET /anthropic/v1/sessions`). It holds just two values: `id`, the agent's unique identifier, and `version`, an int32 giving the version of the agent that the session was created from. The session's copy of the agent is not in the list; retrieve the individual session to read it.

```json
{ "agent": { "id": "agent_011CZkYpogX7uDKUyvBTophP", "version": 1 } }
```